**Deciding who executes a tool call**

An inventory lookup written inside a team's own application has to be run by that application. Claude can request the lookup, after which the team's code carries it out and hands back the result. On Claude Platform that arrangement is called custom tools. If the lookup is instead offered as a tool by a remote MCP server, the team can let Claude call it there without operating an MCP client of its own. That second arrangement is the MCP connector.